A `web_fetch` call in a streamed Claude Messages API response begins with a `content_block_start` event holding a `server_tool_use` block. The URL follows in `content_block_delta` events of type `input_json_delta`, inside `partial_json`. After a pause for retrieval, another `content_block_start` delivers a `web_fetch_tool_result` whose `tool_use_id` matches the call's `id`. Claude's response then resumes.

```sse
event: content_block_start
data: {"type": "content_block_start", "index": 1, "content_block": {"type": "server_tool_use", "id": "srvtoolu_xyz789", "name": "web_fetch"}}

event: content_block_delta
data: {"type": "content_block_delta", "index": 1, "delta": {"type": "input_json_delta", "partial_json": "{\"url\":\"https://example.com/article\"}"}}

// Pause while fetch runs

event: content_block_start
data: {"type": "content_block_start", "index": 2, "content_block": {"type": "web_fetch_tool_result", "tool_use_id": "srvtoolu_xyz789", "content": {"type": "web_fetch_result", "url": "https://example.com/article", "content": {"type": "document", "source": {"type": "text", "media_type": "text/plain", "data": "Article content..."}}}}}
```